**Waiting until an MCP server connects, fails, or lists its tools**

Two waiting rules in the Claude Agent SDK depend on the server's outcome. Under one, the first turn holds until an in-process SDK server, running inside the application, has connected and listed its tools, and `MCP_TIMEOUT` limits every connect attempt. Under the other, the turn holds until a stdio, HTTP, or SSE server succeeds or fails, with `MCP_TIMEOUT` ending the connection attempt. That second rule excludes HTTP or SSE servers with a cached tool list and the `permissionPromptToolName` server. Both rules cover Model Context Protocol (MCP) servers configured in `options.mcpServers`.